**The mention-only instruction for a Claude Tag channel**

This message tells Claude Tag, the Claude app for Slack, to stop replying in a channel unless it is mentioned:

```
@Claude only respond in this channel when someone @-mentions you
```

Post it at the channel's top level, not in a thread. Claude confirms the change. The change applies to the whole channel rather than only to the person who posted the message, so everyone in that channel is affected by it.